# Review notes on a Claude Ship pilot plan

An engineering manager drafted a short plan for piloting Claude Ship, the agents that help get GitHub pull requests ready to merge: Code Review, PR Steward (public beta), and Claude Approvals (public beta). A colleague left three comments on it.

> **Draft, line 1:** "Our organization has a paid Claude plan, so we qualify."

**Comment:** Name the plan. Claude Ship is for organizations on Team and Enterprise plans, so the draft should confirm that we're on one of those two.

> **Draft, line 2:** "There are no other prerequisites for availability."

**Comment:** Add a check of the organization's configuration. An organization can't use any of the three agents if it has Zero Data Retention enabled, has the HIPAA configuration applied, or has customer-managed encryption keys. One of the three is enough to rule Claude Ship out. Claude Approvals also carries additional limits of its own, so clearing these three doesn't confirm that Approvals is available to us. List it as a separate item to verify.

> **Draft, line 3:** "If costs run high, we'll stop everything by turning off usage credits in **Organization settings > Usage**."

**Comment:** This rollback won't stop the spending. A Claude Ship agent that's on goes on running, and the organization goes on being billed, even with usage credits turned off. The charges end when the agent itself is turned off. Rewrite the line so that the rollback disables Claude Approvals, then PR Steward, then Code Review.

> **Revised line 3:** "If costs run high, we'll turn off the Claude Ship agents, starting with Claude Approvals. Turning off usage credits is not part of the rollback."